`deny` is the answer to give a paused tool call in Claude Managed Agents when nobody is watching the run. Pauses of this kind can occur under the `auto` permission policy, and the application replies from the loop that streams the session's events. The other answer, `allow`, must never be handed to every paused call. In TypeScript the policy can be set in the `default_config` of `agent_toolset_20260401`:

```typescript
default_config: { enabled: true, permission_policy: { type: "auto" } },
```